# Cooperative cancellation in the MCP Tasks Extension

The Model Context Protocol (MCP) Tasks Extension lets a server answer a `tools/call` request with a task handle and deliver the result later. SEP-2663, a Final Extensions Track proposal created 2026-04-27, records the design as it was accepted. Changes made after finalization appear in the current specification, which is authoritative.

A client that wants an in-progress task stopped sends `tasks/cancel`, naming the task by its string `taskId`. The `notifications/cancelled` notification MUST NOT be used to cancel a task.

```typescript
interface CancelTaskRequest extends JSONRPCRequest {
  method: "tasks/cancel";
  params: {
    taskId: string;
  };
}

type CancelTaskResult = Result; // empty acknowledgement
```

The server MUST reply with an empty acknowledgement, and that result MUST have `resultType` set to `"complete"`. When the `taskId` matches no task the server knows about, it SHOULD return a JSON-RPC error.

Two properties limit what the acknowledgement means.

**Cancellation is cooperative.** The request expresses the client's intent, and the server chooses whether to honor it and when. Acknowledging is the server's only obligation. It may let the work run on, so nothing guarantees that the task ever reaches `cancelled`.

**Cancellation is eventually consistent.** The status a client can observe may lag behind the acknowledgement. The task MAY still report `working`, or another non-terminal status, after the server has replied. If the work finished before the cancellation could take effect, the task MAY settle in a terminal status other than `cancelled`.

An acknowledgement of `tasks/cancel` therefore shows that the server received the request, but it does not show that the work has stopped.